The `debug` skill in Anthropic's Engineering plugin, part of the knowledge-work-plugins repository, is called with a slash command followed by one argument:

```
/debug $ARGUMENTS
```

Here `$ARGUMENTS` stands for the text that the user supplies. The skill's argument hint, `<error message or problem description>`, says what that text should be: either the error message itself or a description of what is going wrong.